`user.define_outcome` turns the start of a Claude Managed Agents (beta) session into a loop of grading and revision in place of a one-off instruction. The developer writes a rubric, a set of criteria for the deliverable. The harness that runs the session grades each iteration against that rubric, and the agent revises until the deliverable passes. The optional `max_iterations` field limits the rounds (default 3, maximum 20). This event takes the place of a `user.message` kickoff and is not sent along with one.

```typescript
await client.beta.sessions.events.send(session.id, {
  events: [
    {
      type: "user.define_outcome",
      description: "Write a competitor-pricing report as report.md",
      rubric: { type: "text", content: "- Every claim cites a source URL" },
    },
  ],
});
```